Renewal Watcher, the managed-agent template in anthropics/claude-for-legal that reports on contract renewal deadlines, comes with a README caution: "Quiet weeks are not clean weeks." A contract that the agent doesn't surface may be missing from the CLM (contract lifecycle management system), mis-tagged, or past its notice window without the metadata reflecting that. The all-clear footer on the report means that the agent ran, not that nothing needs doing.